Each time Viktor asks `@claude` for a fix in a pull request comment, he appends the same reminders: use the team's naming style, add a test, and avoid the old date helper. His teammates forget to add them, so the results vary with who asked.

Those rules belong in a `CLAUDE.md` file in the repository root. It is the place to define code style guidelines, review criteria, project-specific rules and preferred patterns. When Claude runs through the Claude Code GitHub Action, it follows these guidelines while creating pull requests and responding to requests, so Viktor writes them once and commits the file. He should keep the file concise, because Claude reads `CLAUDE.md` on every run, and each run consumes tokens.